`phone:write:alert_setting`, `phone:read:alert_setting`, `phone:read:list_alert_settings` and `phone:delete:alert_setting` are stems of Zoom Phone OAuth scopes for alert settings, according to the granular-scopes reference in the Zoom plugin from Anthropic's knowledge-work-plugins repository. They map to Add an alert setting, Get alert setting details, List alert settings with paging query and Delete an alert setting. Every stem is completed by an `:admin` or `:master` suffix, for example `phone:delete:alert_setting:master`.